Seconds after a server picks up a job, a dental-supply reorder agent goes quiet. The developer scrolls through the session's events looking for an error and finds none. The agent has saved notes on each clinic's usual orders attached.

This pattern matches a memory store mount failure in Claude Managed Agents (beta) on a self-hosted worker, the process on your own host that claims queued work. When the worker cannot mount an attached memory store at claim time, it fails the work item. From the session's side, the only trace is its state: `idle`, with a `requires_action` stop reason, shortly after the claim, and no error event.

Read the worker's log for the cause. The lines to search for are `the work item carried no sessions token`, `something already exists at the memory store's path`, and `cannot create the memory store's folder`.